**Q: On Windows, I tried adding a shared network folder with `/add-dir` using its UNC path and Claude Code refused. What's the workaround?**

Use a mapped drive letter for the share. Claude Code 2.1.257 (September 1, 2026) changed how extra directories are accepted: network paths are refused with a message before Claude Code touches them. The refused paths are UNC shares, like yours, and `/net/<host>` automounts.

Switching to another way of adding the folder makes no difference, because the change covered all three: the `--add-dir` flag, the `/add-dir` command, and the `additionalDirectories` setting. On Windows, map the share to a drive letter and give Claude Code the path on that drive instead.